**Omitting `version` in a `predefined_agents` entry**

`version` is optional in a Claude Managed Agents (beta) `predefined_agents` entry such as `{"type": "agent", "id": agent.id}`. Leaving it out still produces a pinned reference. The pin is the referenced agent's latest version at one of two moments: when the agent that lists it is created, or when an update sends the list. This holds under `subagents` and `workflows` of the `multiagent_20261001` type, which is unavailable on Amazon Bedrock.